**I'm new to Anthropic's sales plugin. Am I right that it's tied to particular vendors, so my team would have to switch tools to use it?**

No. The plugins in Anthropic's knowledge-work-plugins GitHub repository, the sales plugin among them, are tool-agnostic. Their workflows are written around categories of tool, such as CRM, chat and email, rather than around named products. The plugin does ship a file called `.mcp.json` that pre-configures specific MCP servers, which are the connectors that link the plugin to outside tools. That pre-configured set is not a limit. Any MCP server that belongs to the same category works.